`#zmmtg-root` and `#aria-notify-area` are two DOM elements that Zoom Meeting SDK Web Client View adds to the page automatically. Client View is the full-page Zoom meeting interface rendered by the `ZoomMtg` singleton. `#zmmtg-root` is the main meeting container, while `#aria-notify-area` carries accessibility announcements. The `zoom-meeting-sdk-web-client-view` skill in the partner-built Zoom plugin warns about both: "Do NOT manually create or remove these."